**Q: Our org is on Legacy ZDR and the EFS card can't be selected in the new workspace form. I figured I'd create it anyway and enable EFS afterwards?**

Don't create the workspace. That workaround is for organizations with no Legacy Zero Data Retention (ZDR) arrangement. On Claude Models on Google Cloud (Anthropic managed), an organization with Legacy ZDR has to select the **Enterprise Frontier Safeguards** card during creation, because the Claude Console doesn't let you select that card for an existing workspace on **Legacy ZDR**.

Stop at the form and check whether your storage bucket passed **Test setup**. If the test passed and the card for Enterprise Frontier Safeguards (EFS, in beta) still can't be selected, contact your Anthropic account team.